Two colleagues at a construction company disagree about when the clock stops on a hire. The site director counts until the new estimator's first day, and the recruiter counts until the estimator said yes. The `recruiting-pipeline` skill in Anthropic's HR plugin, from anthropics/knowledge-work-plugins, sides with the recruiter. It defines time to fill as the days from the req (the requisition, or opened job) being open to the offer being accepted, so the start date is not the end point. The skill defines a neighboring metric as well: offer acceptance rate is offers extended versus offers accepted. If the company extended five offers and four were accepted, those are the two counts that the rate compares. Both metrics depend on acceptance, one for its timing and the other for its frequency.